**Q: If I paste a link to my history lesson, doesn't fetching the page give `k12-lesson-differentiation` everything it needs, so it can skip the standards step?**

It doesn't. In Anthropic's `k12-lesson-differentiation` skill, fetching a linked social studies lesson completes Step 1 only. Claude must still continue to Step 2, "Ground in standards," and the skill calls skipping that step after a URL fetch the same critical failure as skipping it for an uploaded lesson. For a link, Claude is told to fetch and read the content first, then confirm grade level, subject, standard, learning objective and lesson structure. Should the fetch fail or return unusable content, the instruction is to surface the error clearly and ask for pasted text or an uploaded file, never to silently fabricate a lesson.